**How to make a Plugin required with the Claude Plugins API**

These steps use curl and the Set Plugin Installation Setting endpoint, which writes the installation setting of an organization-owned Plugin. The Plugins API works for Claude Enterprise organizations only, and not for those with HIPAA readiness enabled.

1. Put an Admin API key that has the `write:plugins` scope in `ANTHROPIC_API_KEY`. That is the credential the endpoint accepts.
2. Set `PLUGIN_ID` to the Plugin's ID, which is prefixed `plugin_`.
3. Set `TARGET` to `organization` for the organization-wide setting, or to an RBAC Group's ID (prefixed `rbac_group_`) to write only that group's own setting.
4. Send the request:

```bash
curl https://api.anthropic.com/v1/organizations/plugins/$PLUGIN_ID/installation_settings/$TARGET \
    -H 'Content-Type: application/json' \
    -H 'anthropic-version: 2026-10-21' \
    -H "Authorization: Bearer $ANTHROPIC_API_KEY" \
    -d '{
          "installation_preference": "required"
        }'
```

This command has no beta header. The endpoint accepts `anthropic-beta: ce-plugins-2026-09-01` without requiring it, but a request that omits it must send `anthropic-version`, as this one does.

5. Read the 200 response. The sample below shows its shape for an organization-wide setting that holds `auto_install`:

```json
{
  "created_at": "2026-03-14T09:26:53.589793Z",
  "installation_preference": "auto_install",
  "plugin_id": "plugin_01JyHfbRkZvD1gW7oTqXc3Ne",
  "target": {
    "type": "organization"
  },
  "type": "plugin_installation_setting",
  "updated_at": "2026-03-14T09:26:53.589793Z"
}
```

Note that `target` is a plain string in the path but an object in the response.